**I have a test asserting that the `diagnostics` key is absent when I send the cache diagnostics beta header with no `diagnostics` object. It used to pass. Bug?**

The test encodes old behavior. On September 18, 2026, Claude API responses to requests carrying the `cache-diagnosis-2026-04-07` beta header started to always include the `diagnostics` field. Where the field was previously omitted because the request had no `diagnostics` object, it now comes back like this:

```json
"diagnostics": null
```

Change the assertion from "key is missing" to "value is `null`". Dropping the header won't restore the old shape: on September 23, 2026, cache diagnostics left beta, and all `POST /v1/messages` responses began to include the field.